CLAUDE.md, the instruction file Claude Code reads at the start of every session, is the place to write down what you would otherwise re-explain. Four situations call for adding to it:

* Claude makes the same mistake a second time.
* A code review catches something Claude should have known about this codebase.
* You type the same correction or clarification into chat that you typed last session.
* A new teammate would need the same context to be productive.